# Windsor.ai for Social Media: An Overview

Windsor.ai for Social Media is a connector listed in the Claude marketplace. It analyzes and posts organic social content, meaning social content as distinct from paid ads, on seven platforms: Instagram, Facebook, TikTok, YouTube, LinkedIn, Threads and Google Business Profile. Beyond analysis and posting, the connector replies to comments and reviews and updates videos and listings.

## Purpose

The marketplace listing describes the product as "a focused workspace for organic social." A user connects accounts on the supported platforms and can then compare reach, engagement and follower growth from one channel to another.

## Scope

Only social sources can be connected through it. The listing gives a reason for this limit: it keeps the tools on task. Paid advertising falls outside that scope, and a user who wants paid ads covered adds either Windsor.ai for Paid Media or the main Windsor.ai connector.

## Reports and changes

The connector's capabilities come in two kinds. Reports are figures that a user asks for, such as views or follower growth. Changes alter something on an account, such as publishing a post or replying to a comment. According to the listing, Claude asks the user to confirm each change before it runs.

## Relationship to the platforms

Although the connector works with accounts on these seven services, the listing states that Windsor.ai is independent. It is not affiliated with the connected platforms, and they do not endorse it.